**Q: So I made an alert rule through Grafana's API, all good, but now my teammate opens it in the Grafana UI and can't change anything. Did I break permissions somehow?**

The likely cause is provenance. As the grafana-api skill's reference in anthropics/claude-tag-plugins explains, resources created through Grafana's provisioning API (the paths under `/api/v1/provisioning/`) are flagged as provisioned, and the Grafana UI refuses to edit provisioned resources.

If humans should be able to edit the result in the UI, send this header on the provisioning `POST` or `PUT`:

```
X-Disable-Provenance: true
```

For example, adding it to `POST /api/v1/provisioning/alert-rules` creates a rule that can be edited in the UI afterward.